**Q: When I cap `Grep` results, how do I get the full total, and how do I know the search actually finished?**

The `Grep` tool in the Python Agent SDK has optional output keys for both, each tied to a Claude Code version. Two of them give the total before the paging inputs `head_limit` and `offset` are applied. `totalFiles` does so in `files_with_matches` mode and needs v2.1.208 or later, while `totalLines` does so in content mode and needs v2.1.210 or later.

For completeness, check `timedOut`, which requires v2.1.317 or later. A True value means the search stopped early, so the results may be incomplete.

```python
# output is the Grep tool's output dict
if output.get("timedOut"):
    print("Results may be incomplete")
```